`/create-docker-mcp-tunnel`, the command in the mcp-tunnels plugin, shows its CA and server certificate commands in a form written for Linux and macOS. The MCP tunnels quickstart, which the command follows, also provides a Windows PowerShell variant of this step. The command instructs Claude to offer that variant if the user is on Windows.